If a teammate opens a close dashboard made in Claude without having connected the ledger, they are missing something the dashboard needs. Unless live sharing (beta) has been allowed by the organization and switched on, the data is loaded with each person's own connections rather than the creator's. This is the default behavior of shared dashboards. Dashboards and slides are both handed to colleagues the same way as a Claude doc, by clicking Share.